Five tools become available through the BigQuery integration in the Claude marketplace. For datasets there are `list_dataset_ids` and `get_dataset_info`, while `list_table_ids` and `get_table_info` carry table in their names, and `execute_sql` completes the set. These five make up the tool list shown for the Google Cloud BigQuery connector for Claude on claude.com.